Eight tools make up the set that Claude gains for working with Print.com's catalogue, prices, shipping and orders. Five of them share the `get_product_` prefix: `get_product_accessories`, `get_product_info`, `get_product_presets`, `get_product_price` and `get_product_share_url`. The remaining three are `list_products`, `get_shipping_possibilities` and `get_orders`. Together they form the tool list of Print.com BV's connector for Claude, the Print.com connector on the Claude marketplace.